Editing a file, running `git add` and running `git commit` are the actions needed to update CHANGELOG.md and commit the result, and they are the three that a changelog command in the Claude Agent SDK for Python repository permits. The restriction is written as an `allowed-tools` setting in the header of the command's Markdown file:

```yaml
---
allowed-tools: Edit, Bash(git add:*), Bash(git commit:*)
description: Generate changelog for a new release version
---
```

That header belongs to the `generate-changelog` command in anthropics/claude-agent-sdk-python.